**Q: Helm reported success on both charts during my rollback of self-hosted Claude Managed Agents. Isn't that proof enough to let client traffic back in?**

Not yet. After you roll back to the old release, test it with a real session before clients return. First, restart any port-forward and any workers that you stopped for the outage. Next, start a session and ask the agent to run a command. A command that runs is your signal to start the clients again. If the command doesn't run, or if an earlier rollback step failed, leave the clients stopped and troubleshoot the deployment. The same check applies on Kubernetes and on Docker Compose.